**How Claude Code first fills in `switchModelsOnFlag`**

`switchModelsOnFlag` is the Claude Code setting that controls whether a request flagged by a safety classifier switches to a fallback model without asking. If you haven't set it, Claude Code may ask, the first time a flagged request would switch models in an interactive session, whether to switch automatically from then on. Your choice is saved as that key in your user settings. Staying on the current model saves `false`, which matches **Ask each time** in `/config`. Dismissing the question saves nothing, and Claude Code asks again at the next flagged request that would switch models.